Ingrid edits copy for an outdoor-clothing brand whose voice is dry and understated. She has been telling Claude to use the brand guide for inspiration, and she spends her review time rewriting cheerful sentences to make them sound like the company.

What needs changing is the wording of her prompt in Claude Cowork. She should tell Claude that the guidelines are non-negotiable, with the brand guide placed in the working folder that Claude reads from. The line to include is:

```
Hold our voice and the approved messaging exactly
```

This phrase treats the brand guide as a constraint rather than as inspiration. As a result, Ingrid's review is about fit and no longer about rewriting tone. In the full on-brand content prompt, the line comes right after the list of assets to draft.